**Q: What would make a Zoom Contact Center native service simply not respond?**

In the partner-built Zoom plugin for Claude, the Contact Center troubleshooting guide "Common Drift and Breaks" points to three likely causes. SDK initialization may have executed too late. The app may be using the wrong channel item, which the guide describes as an `entryId` versus `apiKey` mismatch. Or the listeners or delegates may have been attached after the service had already started. Two of the three are questions of ordering, while the channel item problem concerns the pairing between item and channel. The plugin is published in the GitHub repository anthropics/knowledge-work-plugins.